**My manager wants a one-paragraph estimate: how much relearning does a Claude Agent SDK team face when adopting Claude Managed Agents?**

Little at the conceptual level. A team that has built on the Claude Agent SDK already thinks in agents, tools, and sessions, and Claude Managed Agents (beta) uses those same ideas. Most of the work is mapping SDK configuration objects to their API-side counterparts. For example, `ClaudeAgentOptions(...)` maps to `client.beta.agents.create(...)`, and `ClaudeSDKClient(...)` or `query(...)` maps to `client.beta.sessions.create(...)`. The substantive change is where things run: the SDK executes in a process your team operates, while Managed Agents executes in Anthropic's infrastructure. Custom tool functions are the exception, since they still run in your process. On Amazon Bedrock, parts of this migration path don't apply as written.